A developer answers a waiting call or sends a message in a Claude Managed Agents session with async tools (beta), the server begins to run the thread again, and an error arrives at that point. This can happen on any thread. The error is an `exhausted` error from outside a model request, meaning a `session.error` event with a `retry_status` of type `exhausted`. It belongs to the single kind of stop at which, on the primary thread, the next message ends the agent's open scripts.